Under `inline-tools-2026-09-15`, a Claude API beta, a harness can revise a tool's description or schema while keeping its name, and preserved thinking stays intact. Rather than editing the stored `tools` array, which would fail the prefix check on earlier `thinking` blocks as `tool_schema_changed`, the harness appends a `tool_addition` that carries the new definition. With the beta off, a same-name change cannot be expressed in any append-only form, so the changed text has to be offered under a new tool name.